Marta builds a Windows tutoring app, and whenever a student enters the session, the tile meant to show their face stays empty and her log shows error 2. Her app uses the Zoom Video SDK for Windows, and she had put the video subscription in the `onUserJoin` callback.

The singleton hierarchy guide in the Zoom plugin of Anthropic's knowledge-work-plugins repository marks that placement as wrong. When `onUserJoin` fires, the user's video may not be ready yet, so `subscribeWithView`, which attaches a video stream to a window, can fail:

```cpp
// WRONG - user's video may not be ready yet
void onUserJoin(..., userList) {
    user->GetVideoCanvas()->subscribeWithView(hwnd, ...);  // Error 2!
}
```

The guide's fix is to move the subscription into `onUserVideoStatusChanged`, the callback that reacts to changes in a user's video status.